**Retrying refused Claude requests: is `fallbacks: "default"` the only route?**

*I'm migrating to Claude Fable 5.2 and heard the skill just adds that one field.*

It is one of three. Fallback setup in `/claude-api migrate`, part of the `claude-api` skill, adds code that retries refused requests through server-side fallback (typically `fallbacks: "default"`), the SDK middleware, or a fallback credit. Your target qualifies. The step applies to these target models:

- Claude Fable 5.2, Claude Fable 5.1 and Claude Fable 5
- Claude Opus 5.6, Claude Opus 5.5 and Claude Opus 5
- Claude Sonnet 5.6 and Claude Sonnet 5.5

Claude Opus 4.8 and Claude Opus 4.7 are not on that list of targets for fallback setup.